Tomás runs a small museum audio-guide service, and his experiments and paying visitors currently share the same Claude API setup. His deployment script, written in Python, should carve out a separate home for live traffic and record its identifier.

That home is a workspace, created through the Admin API. He sets the `ANTHROPIC_API_KEY` environment variable to an Admin API key, since a key scoped to a single workspace won't work, and runs this with the Python SDK:

```python
import anthropic

client = anthropic.Anthropic()

workspace = client.organization.workspaces.create(name="Production")

print(f"id: {workspace.id}")
print(f"name: {workspace.name}")
```

The client reads the key from the environment. The returned object carries `workspace.id`, an identifier with the `wrkspc_` prefix that his script can save, and `workspace.name`, which holds the name he passed. Only organization admins can create workspaces.